**`Sessions.Delete` and `Sessions.Archive` under `client.Beta.Bedrock`**

`client.Beta.Bedrock.Sessions.Delete` calls DELETE /v1/sessions/{session_id} and returns `*anthropic.BetaManagedAgentsDeletedSession`, a type name that lacks the word "Bedrock". `client.Beta.Bedrock.Sessions.Archive` calls POST /v1/sessions/{session_id}/archive and returns `*anthropic.BetaManagedAgentsBedrockSession`. Both are beta methods of the Anthropic Go SDK, and both take the context, a `sessionID` string and a body struct.

```go
client.Beta.Bedrock.Sessions.Delete(ctx context.Context, sessionID string, body anthropic.BetaBedrockSessionDeleteParams) (*anthropic.BetaManagedAgentsDeletedSession, error)
client.Beta.Bedrock.Sessions.Archive(ctx context.Context, sessionID string, body anthropic.BetaBedrockSessionArchiveParams) (*anthropic.BetaManagedAgentsBedrockSession, error)
```